Austin Lau, Anthropic's growth marketing lead, holds that the quality of Claude Cowork output depends mostly on context. In his June 3, 2026 article he wrote that what separates a mediocre Claude Cowork result from a great one "is almost never your prompt, but whether you're providing enough rich context for Claude to work with." He made the point while advising new users to supply files, a folder or a connected app.